**Same headings, different strictness**

A report outline can stay fixed while the instructions around it become tighter or looser. An analysis title followed by Executive summary, Key findings and Recommendations can be required exactly, or it can be offered as a default to adjust "as needed for the specific analysis type." Anthropic's anthropics/financial-services repository shows this with the strict and flexible sample templates in the skill-creator skill's `output-patterns.md`, which share that outline and vary in how far their wording permits departures from it.